**Attributing output to a subagent while streaming**

Enabling partial messages in the Claude Agent SDK gives token-level updates for the main session and none for subagents, whose deltas are not passed along. Code that wants to label output as coming from a subagent therefore can't rely on the Python `StreamEvent` or the TypeScript `SDKPartialAssistantMessage`. It should look at complete messages instead. The field to check there is `parent_tool_use_id`, which on a stream event never has a value other than `None` (Python) or `null` (TypeScript).